**New to Claude Code on the web. My coworker has a Fast mode toggle in her cloud session and I can't find mine. Where should it be?**

Look in the model menu of the composer, the area where you write your message. Claude Code 2.1.281 (September 23, 2026) added a Fast mode switch there for cloud sessions in Claude Code on the web. It is shown only when two conditions are both met: your plan includes fast mode, and the model you have selected supports it. If the switch is missing, compare your selected model with your coworker's first, then check whether your plan includes fast mode. Failing either condition keeps the switch out of the menu.